Rajesh manages relocations for a small engineering firm, and a colleague has suggested a Claude add-on for finding Singapore housing. Before he tells new hires about it, he wants to know who built it and whether anyone has checked who that builder is.

The Claude marketplace listing for ANJU Singapore Property Search answers both questions. Shark Bunny Studio Pte. Ltd. is named as the maker. Its developer tier is Verified, and the listing explains the label this way: "Verified plugins come from developers whose identity Anthropic has verified." The check described there concerns the developer's identity.

Rajesh can also tell staff how it is classified: the plugin appears under two categories, Travel and Websites. It connects to ANJU (anjuspace.com), the site whose Singapore homes for sale and rent it searches.